The output template of the hiring-review skill in Anthropic's employment-legal plugin (anthropics/claude-for-legal) states an overall verdict in this form:

```markdown
**Overall:** [Clear to send | Changes needed | Escalate]
```

Parts on jurisdiction, classification, restrictive covenants, jurisdiction-specific requirements, the offer letter and action items follow. A jurisdiction-assumption note accompanies the review. It says the review applies the rules of the employee's work jurisdiction and may not apply as written if the candidate's work location changes or the role spans jurisdictions.